**Q: I tried `/receipts` from the Receipts plugin for Claude Code and got about a month of data. Am I right that 30 days is only the default, and that I can change the window or look at a single project?**

A: That's right. The Receipts plugin, which builds an impact report from your session transcripts, covers the last 30 days when the command has no argument. The other forms are these:

```
/receipts            # last 30 days (default)
/receipts week       # last 7 days
/receipts quarter    # last 90 days
/receipts 14         # last 14 days
/receipts for myrepo # scope to one project
```

A plain number sets the window to that many days, so `/receipts 14` looks back two weeks. The pattern `/receipts for <project>` limits the report to the project you name.